`messages.append({"role": "assistant", "content": response.content})` is the Python SDK line that round-trips `advisor_tool_result` blocks verbatim for the Claude API's beta advisor tool, where an executor model consults an advisor model. After it, add the next user message and repeat the call with the same `tools` list and beta header:

```python
messages.append({"role": "assistant", "content": response.content})
messages.append({"role": "user", "content": "Now add a max-in-flight limit of 10."})

response = client.beta.messages.create(
    model="claude-sonnet-5",
    max_tokens=16000,
    betas=["advisor-tool-2026-03-01"],
    tools=tools,
    messages=messages,
)
```